Priya builds a customer help bot for a bicycle shop using Claude. Every few days she rewrites the instructions, tries two questions, and keeps whichever wording feels nicer. She has no record of whether anything has improved.

What she needs is a prompt evaluation (eval) workflow, a repeatable process that scores a prompt. The Claude Academy course on Claude with Amazon Bedrock describes a typical one in five steps:

1. Draft an initial prompt.
2. Create an evaluation dataset of sample inputs.
3. Feed the dataset through Claude and collect the responses.
4. Feed the responses through a grader, which scores their quality.
5. Change the prompt and repeat.

After one pass through the first four steps, Priya has a baseline score for her help bot's prompt. Each later rewrite goes through the same pipeline and gets its own score, which she can compare with the baseline.